Chats and remote sessions are separate records in a Compliance API export of Claude in Chrome, the browser extension that offers Claude in a side panel. A chat (from the unified Claude experience) can continue in a remote session (a Cowork session in the cloud, `product_surface` `cowork_remote`). Each of the two can hold content missing from the other, so a Claude Enterprise export should keep both and discard neither as a duplicate.